Whether cell type labels exist decides which model to use for scRNA-seq integration in the scvi-tools skill of Anthropic's bio-research plugin. The skill's quick decision tree asks that one question. Data without labels leads to the reference file `references/scrna_integration.md` and the scVI model. Data that has labels leads to `references/label_transfer.md` and the scANVI model.